The Dropbox plugin for Claude can both create and inspect file requests. A file request is a Dropbox feature used to collect uploads. In the plugin's marketplace listing, the example prompt for this feature is "Create a Dropbox file request for vendor invoices." The user makes such a request in plain language after installing the plugin and connecting their Dropbox account.